A tabletop miniature shop has a Claude assistant on the Messages API that handles stock questions all day. Once in a while, someone asks it to balance an entire army list, and that single answer comes out thin. The developer's first idea is to turn up the reasoning for every request.

Claude Platform offers two ways to change how much Claude thinks before answering. Effort changes how readily and how deeply Claude thinks. Raising it helps when answers are shallow, and lowering it helps when routine requests cost too much or take too long. The second way is steering thinking from the prompt, which is meant for one hard or one routine turn.

Since only the occasional army list needs more depth, the shop steers that turn from the prompt. If shallow answers were common across the chat, raising effort would be the right move.